**Code review: grouping agent lifecycle activities by workspace**

The Python code under review processes the `data` array returned by the Compliance API endpoint `GET /v1/compliance/activities`. It is meant to group agent lifecycle activities on the API platform by workspace.

```python
AGENT_TYPES = {"platform_agent_created", "platform_agent_deleted"}

def group(activities):
    groups = {}
    for a in activities:
        if a.get("type") in AGENT_TYPES:
            groups.setdefault(a["workspace_id"], []).append(
                (a["created_at"], a["agent_id"]))
    return groups
```

**A lifecycle type is missing.** Besides creation and deletion, the feed records archiving as `platform_agent_archived`. All three activities identify the agent through `agent_id`, a string such as `"agent_01HX..."`, so `a["agent_id"]` is safe for each of them.

**`workspace_id` can't be indexed directly.** It is a tagged workspace ID such as `"wrkspc_01HX..."`, but it is optional and nullable on these three types, because org-scoped credentials may not resolve a workspace at request time. A missing key raises `KeyError`, and a null value lands under `None`. Both cases belong in one explicit bucket.

**`created_at` is optional too.** These activities carry a `type` and an `actor` (`APIActor`, `UserActor`, `UnauthenticatedUserActor` or another kind), while `id`, `created_at`, `organization_id` and `organization_uuid` may be absent. The last two may also be null.

The revised version handles all three points:

```python
AGENT_TYPES = {
    "platform_agent_created",
    "platform_agent_archived",
    "platform_agent_deleted",
}

def group(activities):
    groups = {}
    for a in activities:
        if a.get("type") in AGENT_TYPES:
            key = a.get("workspace_id") or "no workspace"
            groups.setdefault(key, []).append(
                (a.get("created_at"), a["type"], a["agent_id"]))
    return groups
```